# Why the Claude Tag API inspects additions and tolerates what is already there

One principle explains several Bundle rules in the Claude Tag API (beta, Claude Enterprise organizations only): certain checks target what a request adds, and existing content can be returned untouched.

**Plugins.** Update Bundle Plugins validates only plugins that the Bundle doesn't already hold. A plugin that content scanning now withholds, one that was deleted, one hidden from members or with its marketplace, or an entry from claude.ai that isn't a plugin ID can come out of Get Bundle Plugins and go straight back in. A new plugin that fails the conditions returns `400` with `plugin_not_available`, and the API stores no part of that request. Organizations with restricted changes might be unable to add any plugin.

**Repositories.** Size limits matter only when Update Bundle Repositories adds an entry, meaning one that a current read doesn't return in the same list. Going over returns `400` with `repository_limit_exceeded`.

| What is counted | Maximum |
| --- | --- |
| Distinct entries in the list receiving the addition | 1,000 |
| GitHub organizations and personal accounts where the Bundle has access | 32 |
| Individually named write-access repositories in one organization or account | 5,000 |
| Read-only repositories in one organization or account | 5,000 |

A wildcard entry, `owner/*`, uses one of the 1,000 slots. The other three limits include access that reads leave out, such as access to a personal account's repositories, so a visible list can understate usage.

**Oversized lists.** People working in claude.ai can fill a repository list past 1,000 entries. The API will read it, accept it back and remove entries from it. An addition succeeds only if that same request reduces the list to 1,000.